**Q: When I send conversation history back to the Claude API, can I strip the thinking blocks out of earlier assistant turns? I only display the text anyway.**

Keep them in. With current Claude models, append each assistant turn to the history exactly as the API returned it, including the thinking blocks (the blocks that carry the model's thinking), and pass those blocks back unchanged. Treat the history as append-only: new turns are added at the end, and existing ones stay as they are. What your interface displays is a separate matter from what you send. Store the full assistant turn from the response, and reuse that stored copy in the next request instead of rebuilding it from the visible text.